# Separate matchers under `hooks.Notification` in Claude Code

`hooks.Notification` accepts several entries, and each entry has its own `matcher` naming a notification type. Claude Code runs the handlers of the entry whose matcher fits the notification that fired. The configuration below calls one script for `permission_prompt`, when Claude needs approval, and another for `idle_prompt`, when Claude has been idle. An entry with no matcher runs for every notification type.

```json
{
  "hooks": {
    "Notification": [
      {
        "matcher": "permission_prompt",
        "hooks": [
          { "type": "command", "command": "/path/to/permission-alert.sh" }
        ]
      },
      {
        "matcher": "idle_prompt",
        "hooks": [
          { "type": "command", "command": "/path/to/idle-notification.sh" }
        ]
      }
    ]
  }
}
```